A ski-resort app has two agents on Claude Opus 5.5: one answers guests about lift queues, the other writes an overnight snow report. The developer wants only the first to be quick and plans to flip a speed flag on the shared model. The server is self-hosted Claude Managed Agents with the `foundry` provider, Microsoft Foundry.

That plan would break things. Setting `fast_supported` on the standard `claude-opus-5-5` model makes every turn fail for agents that request fast mode. With `foundry`, fast mode is a separate model, `claude-opus-5-5-fast`. Every request to it runs in fast mode and costs more than the standard price.

The choice is therefore made through each agent's model. Once the fast model is deployed in Foundry and added to the server's settings file, the guest-facing agent uses it and leaves out `speed`. The snow-report agent stays on `claude-opus-5-5` at the standard price.